Tampered copies are the worry behind a chess-coaching app for iPad. If someone alters the app and passes it around, the developer does not want that altered build spending his Claude budget.

App Attest on Claude Platform checks for exactly this. He registers the app in the Claude Console. Each installation then uses Apple's App Attest service to prove that it is a genuine, unmodified build of that registered app. Once the proof is made, Anthropic issues the device a short-lived access token, and usage under that token is billed to his workspace.

The proof is made per installation, and no API key ships in the app. It works for iOS and macOS apps that send requests to `api.anthropic.com`, through the Claude for Foundation Models Swift package (beta, requires the OS 27 betas).